**Test plan: loops that decide when a Claude turn is finished**

This plan covers two Python helpers that call `claude-opus-5-6` through the Claude Messages API. Tests feed each helper a scripted sequence of `stop_reason` values, the field that states why Claude stopped.

**Helper 1: `get_complete_response(client, prompt, max_attempts=3)`.** It runs a `for` loop, sends each request with `max_tokens=4096`, adds each response's text to `full_response`, and breaks when `stop_reason` is not `max_tokens`. After a `max_tokens` stop, it replaces the conversation:

```python
messages = [
    {"role": "user", "content": prompt},
    {"role": "assistant", "content": full_response},
    {"role": "user", "content": "Please continue from where you left off."},
]
```

| Scripted stop reasons | Expected result |
| --- | --- |
| `end_turn` | One request; its text is returned |
| `max_tokens`, `end_turn` | Two requests; both texts are joined |
| `max_tokens` three times | Three requests; the joined text is returned, still truncated |
| `max_tokens`, `model_context_window_exceeded` | Two requests; the loop breaks |

Also assert that every follow-up request has three messages, and that the `assistant` message holds all text gathered so far, not merely the latest piece.

**Helper 2: the basic manual tool loop.** It runs tools and sends another request while `stop_reason` is `tool_use`, and it returns the first response with any other value. Script `tool_use`, `tool_use`, `end_turn` and expect the third response back.

**Configurations that neither helper should serve:**

- *Resumable Messages (beta) enabled.* One turn can then span several requests, and `content` in a truncated response omits the incomplete block. Helper 1 can lose text, so these requests must follow the Resumable Messages steps for resuming a turn.
- *Async tools.* Helper 2 may return while a tool call is still running. The SDK tool runner is no substitute, as it lacks async tool support too. A dedicated async tool loop is required.